A solo developer wants to define a niche optional capability for the Model Context Protocol (MCP) that only her own tools and a few partners would use. She has no role in the MCP project and wonders whether she may run it herself.

SEP-2133, created on 2025-01-21, describes this case as an unofficial extension. Unofficial extensions may be introduced and governed by developers outside the MCP organization. They are not recognized by MCP governance, which sets them apart from the official and experimental extensions that the proposal defines. SEP-2133 also said that externally maintained extensions would likely come at a later stage.

She can govern her extension herself, and she should tell her partners plainly that MCP governance does not recognize it. The proposal is preserved as a historical record, so the current MCP specification and its changelog show what applies now.